The tres-cost-basis skill is one of the skills in the TRES Finance plugin for Claude Code, a plugin covering blockchain accounting workflows, ledger management and transaction analysis. Its instructions live at `tres-finance-plugin/skills/tres-cost-basis/SKILL.md` in the anthropics/claude-plugins-community GitHub repository. The skill describes itself as end-to-end: it manages cost basis calculation, strategy configuration, reevaluations, financial issue review and related operations in TRES Finance.